**How to get your guidelines loaded in the Brand Voice plugin**

The brand-voice-enforcement skill, part of Tribe AI's Brand Voice plugin for Claude Cowork, needs brand guidelines before it writes. It tells Claude to search in a fixed order and stop at the first hit, so you can supply guidelines at any of three points.

**Generate them in the session.** If you ran `/brand-voice:generate-guidelines` earlier in the same session, the guidelines are already in the conversation and are used directly. The skill ranks these first because it considers them the freshest and the best reflection of your most recent intent.

**Keep them in a local file.** The second place is `.claude/brand-voice-guidelines.md` inside your working folder. The skill says to resolve this path relative to your working folder and not to the agent's current working directory, because in Cowork the agent runs from a plugin cache directory, not your project. With no working folder set, this lookup is skipped.

**Answer when asked.** If both checks fail, Claude is to say that it couldn't find your guidelines, offer three options and wait before proceeding:

- Run `/brand-voice:discover-brand` to find brand materials across your platforms.
- Run `/brand-voice:generate-guidelines` to create guidelines from documents or transcripts.
- Paste guidelines into the chat or point to a file.

**Set enforcement behaviour separately.** Wherever the guidelines came from, the skill also reads `.claude/brand-voice.local.md`. That file holds `strictness` (strict, balanced or flexible) and `always-explain`. Setting `always-explain` to true adds brand application notes to every response.